Lighting cues for a community theater live in plain text files, and the volunteer who maintains the software wants Claude to retime them between rehearsals. The repository is empty, and it is unclear what to write first.

Claude's text editor tool on the Claude API leaves the file work to the application, so the first step is initializing an editor implementation. That means helper functions for file operations such as reading, writing and modifying files. Backup functionality is worth considering at this stage too, because it gives a way to recover from mistakes. A start in Python:

```python
import shutil

def read_file(path):
    with open(path) as f:
        return f.read()

def write_file(path, text):
    with open(path, "w") as f:
        f.write(text)

def back_up(path):
    shutil.copy(path, path + ".bak")
```

The code that handles Claude's `view`, `str_replace`, `create` and `insert` commands then calls these helpers, after path validation and permissions checks.